# What a user's delete in claude.ai does to a chat and its contents

When a user deletes a chat in claude.ai, Anthropic's Compliance API treats the chat and the things inside it differently.

The chat record survives. Reading it does not return 404. The chat remains readable and listed, its `deleted_at` field is populated, and its message content is absent.

Attached files usually go with the chat, although some content can remain after a delete. A later request for a removed file returns 404 `not_found_error`. That error has a second possible meaning, namely that the file ID does not exist in any organization the calling key can read, so the status alone does not establish that a chat delete was the cause.

Tool-generated files (`claude_gen_file_...`) and artifact versions (`claude_artifact_version_...`) follow the same pattern. They are usually deleted with the chat they were created in, a user's delete in claude.ai included, again with some exceptions. A 404 on one of these IDs says that it matches nothing readable through the API.

The Activity Feed, which records events such as uploads and deletions, reports this cascade at the chat level. A file removed along with its chat has no `claude_file_deleted` activity of its own. The entry to search for is the chat's `claude_chat_deleted` activity.

Retention policies leave less evidence. If the organization's retention policy deletes a chat, the feed records no `claude_chat_deleted` activity. Consider an uploaded spreadsheet that now returns 404 with neither deletion activity in the feed. The missing entries do not show that the file still exists, since retention expiry of its chat would look the same.